**Q: Can the Claude API return a rate limit error for a reason unrelated to how fast I'm sending? My traffic is light, which is why I'm asking.**

It can. The Claude API uses HTTP 429 with the type `rate_limit_error` for two different situations. One is the familiar case of sending too many requests. The other is reaching a monthly spend cap.

The cause determines how your code should react. A 429 for too many requests is retryable, so trying again is the correct response. A 429 that comes from the spend cap is not retryable. If your request volume is low and 429s keep arriving, consider the monthly spend cap as the cause, and make sure your retry logic does not treat every `rate_limit_error` as temporary.